No error warns you when a model that omits thinking text by default loses its earlier reasoning on a self-hosted Claude Managed Agents server. That loss occurs wherever one setting is switched off or unavailable, and it is available only on `anthropic`, `bedrock`, and a `gateway` provider using `format: anthropic-messages`. The server preserves reasoning by sending earlier thinking back on each call. Whether those calls include the `thinking.block_binding` field and the `thinking-binding-controls-2026-08-01` beta is decided by `inference.thinking_binding`, also set as `CMA_INFERENCE__THINKING_BINDING`.